# Worked example: a quarterly territory review deck in Claude

A seller opens a chat in a Claude project that holds the team's stage definitions and last quarter's deck, with Salesforce connected. The request names the audience, format and sources:

```
Prepare my Q3 territory review for Wednesday's meeting with my manager and
sales leadership. Make it a nine-slide deck my manager can edit, with no more
than one chart per slide and a title that states the slide's point.

Build it from the open-pipeline, closed-won, and closed-lost reports in
Salesforce, and from last quarter's deck and the stage definitions in this
project. Cite the report and its pull date in every footer.

Put your assumptions on the last slide. Where a figure is missing or a deal
has changed forecast category since last quarter, say so on the slide.
```

The footers and the last slide exist so that the deck can be evaluated before anyone uses or shares it. Citations let the seller trace each point, and stated assumptions show where Claude may have lacked context. Anthropic's AI Fluency course calls this kind of evaluation discernment.

The seller checks the deck in this order:

1. **Pull dates.** Pipeline numbers move from day to day, so the footers come first. If deals have changed since the date shown, the seller asks Claude to pull the report again.
2. **CRM comparison.** Totals, stages and risk flags are compared with the CRM and with the seller's own view of each deal.
3. **Internal numbers.** Anything headed to a customer is read for figures such as pipeline coverage or deal size, and those are removed.

Suppose step 2 shows a deal at the wrong stage. The seller says so in the same chat and asks Claude to correct the deck. Any price or commitment given to a customer stays the seller's decision.